What counts as a finished report can be written as conditions to check: one `report.md` in `/mnt/session/outputs/`, a source URL for every claim, a summary table with a row per competitor, and no leftover placeholder text, TODOs or empty sections. In Claude Managed Agents, a Markdown list of such conditions serves as the text rubric of a `user.define_outcome` event, sent in TypeScript with `client.beta.sessions.events.send` (beta).

```typescript
rubric: {
  type: "text",
  content: `- Output is a single \`report.md\` in /mnt/session/outputs/
- Every claim cites a source URL
- Includes a summary table with one row per competitor
- No placeholder text, TODOs, or empty sections remain
`,
},
```